After three unanswered emails, a business development rep learns that his contact at a logistics firm left months ago. He needs to know who holds the purse strings now. Draup for Sales, a plugin in the Claude marketplace backed by Draup's proprietary data, includes buyer information for an account. Its listing says it gives the key executives together with their functions and their budget influence. It also reports recent executive arrivals and exits. By asking about the logistics firm, the rep can see which executives matter, what each one's function is and how much influence each has over budget, and the arrivals and exits cover the kind of change that caught him out. Draup lists finding the right decision makers among the plugin's typical uses.